**A case where retrying beats replaying**

Resending the full conversation in a new create request is the usual answer to `thread_not_found` on Claude API message threads (beta header `message-threads-2026-08-12`), but it can cost earlier thinking blocks. One cause has a better remedy: correct a mistaken value and send the continue request again. That cause is a user profile ID that was introduced, altered or dropped relative to the request that created the thread. The value to check is the `passthrough` user profile ID, which belongs unchanged on all of a thread's requests or on none.